Requests stop and Safety Cases close at the start, and the delete request goes out at the very end. In between, the platform downloads or deletes files and results, then archives each linked workspace, which is irreversible, then lets 3 hours pass if a bucket was attached. A platform on Claude Platform works through this sequence to delete the user profile of an Enterprise Frontier Safeguards (EFS) customer when that profile has a linked workspace.